Announcing changes to tools and resources

The available tools can change and resources can be modified, and the Model Context Protocol (MCP) has a one-way message, needing no response, for each of these events. A change in which tools are available is announced with a Tool List Changed Notification. A modification to resources is announced with a Resource Updated Notification. The first concerns tools and the second concerns resources.